Marek, a touring session drummer, often flies between cities that each have more than one airport. He has noticed that checking only the main airports, or only return fares, sometimes leaves a cheaper route unseen.

The LetsFG plugin for Claude widens the flight search in two ways that address this. It considers every airport in both cities, the departure city and the arrival city. It also looks at split tickets, meaning two separate one-way fares bought in place of a single return fare, whenever the two one-ways cost less than the return. LetsFG's listing in the Claude marketplace describes this step as opening the map. Marek asks Claude for his route in ordinary language, and these alternatives are part of what LetsFG compares.